An office manager who automated her routine work still maintains the agents' notes and rewrites their instructions herself, assuming those parts need a human. Shahboz Ibragimov, an Anthropic business development representative in Japan, made the same assumption about his Nakama fleet on Claude Managed Agents. In his October 16, 2026 post he drew the lesson "Give Claude more room, sooner." At first he updated the knowledge base and edited each agent's instructions by hand, and both worked fine once he let go of them. His agents came to write what they learn into the knowledge base themselves, and the coordinator agent updated the other agents' instructions when he asked in plain English. He concluded he had been too cautious with work he could trust the agents to do.